**Reading the Managed Agents consolidation generator, step by step**

Consolidation is the technique for getting a complete event sequence from a Claude Managed Agents session: on each connect or reconnect, combine the live SSE stream with a fetch of stored history and remove duplicates by event ID. In the Python SDK (beta namespace) it fits in one generator, shown here in three parts.

**Part 1: acquire both sources.**

```python
def connect_with_consolidation(client, session_id):
    stream = client.beta.sessions.events.stream(session_id=session_id)
    history = client.beta.sessions.events.list(session_id=session_id)
```

The order matters. The stream is opened before history is requested, so the history covers everything up to a point when the stream is already listening.

**Part 2: yield history.**

```python
    seen = set()
    for ev in history:
        if not ev.processed_at:
            continue
        seen.add(ev.id)
        yield ev
```

The `continue` sits above `seen.add` on purpose. An event without `processed_at` is waiting in the queue, and the stream sends it after processing. If its ID were recorded here, part 3 would discard that later delivery as a duplicate.

**Part 3: yield live events.**

```python
    for ev in stream:
        if ev.id not in seen:
            seen.add(ev.id)
            yield ev
```

Anything that history already supplied is filtered out, and new events pass through.

**What the caller still has to do.** The `seen` set is created fresh on each connection, so calls from earlier in the session are yielded again after a reconnect. The code that consumes the generator should not start a call that has a result in the history, nor one that its own record marks as started. Every other call needs an answer. Sessions that use async tools have their own additional reconnection guidance.